Before planning an install that avoids a setup token, an administrator may ask whether creating the certificate authority (CA) in-house is offered under different conditions than Claude Enterprise MCP tunnels are. It is offered under the same ones. Supplying the CA, with or without the server certificate for the tunnel stack's proxy, is the approach named your own certificates, and its availability is that of MCP tunnels.